Dr. Haddad is planning his first investigator-led study, and his university department has no numbering scheme for protocols. He wonders what code will appear on the cover.

The clinical-trial-protocol skill for Claude Code, in Anthropic's `anthropics/healthcare` repository, settles this in its Step 2 Clinical Protocol Foundation subskill, which writes the title page. If the sponsor has a protocol number format, that format is used. Otherwise the identifier follows this pattern:

```
PROTO-[InterventionAcronym]-[Indication]-001
```

Since his sponsor has no format, Dr. Haddad's protocol gets the fallback pattern, filled in with his intervention's acronym and the indication. The protocol identifier block also lists the product or device name and a protocol/amendment number, for example "Protocol No.: 001-00" for the initial version.